**First time using the Admin API from Python. Where do my credentials go if `anthropic.Anthropic()` takes no arguments in the examples?**

In environment variables. The Anthropic Python SDK client can read an Admin API key from `ANTHROPIC_API_KEY`, or an access token with the `org:admin` scope from `ANTHROPIC_AUTH_TOKEN`.

```python
import anthropic

client = anthropic.Anthropic()
workspaces = client.organization.workspaces.list(limit=10, include_archived=False)
```

One trap catches people who choose the token. When the two variables are set together, the API key wins: the SDK sends it, and so does the `ant` CLI. To make sure your `org:admin` token is the credential that goes out, unset `ANTHROPIC_API_KEY` before running the script.